# Design note: a local table for chat metadata from the Compliance API

This note maps the chat objects returned by List chats (`GET /v1/compliance/apps/chats`, part of the Claude Compliance API) to columns in a local table. Each object in the response's `data` array becomes one row.

| Field | Content | Nullable |
|---|---|---|
| `id` | Chat ID, such as `claude_chat_abc123` | no |
| `name` | Chat name | no |
| `created_at`, `updated_at` | Date-time strings | no |
| `deleted_at` | Deletion time | yes |
| `href` | Link to the chat | no |
| `model` | Selected model | yes |
| `organization_uuid` | Owning organization | no |
| `project_id` | Project of the chat | yes |
| `tags` | Map of tag key text to value text | no |
| `user` | Creator | yes |
| `organization_id` | Deprecated | no |

**Organization key.** Two fields identify the organization that a chat belongs to. `organization_id`, with values like `org_abc123`, is deprecated. `organization_uuid` holds the organization's UUID, so the table uses that column for joins and builds nothing new on the deprecated one.

**Creator columns.** The `user` object splits into two columns, one for its `id` and one for its `email_address`. Both must allow null, because the whole object is null when the API key is restricted to a single organization and the chat's creator no longer belongs to it.

**Links.** The table stores `href` exactly as received. It is the address at which the chat can be viewed in claude.ai, for example `https://claude.ai/chat/abcdef01-2345-6789-abcd-ef0123456789`. That sample URL does not contain the sample ID `claude_chat_abc123`, so the interface displays the returned value instead of assembling a link from `id`.